**Questions and Answers for Scientists Using the Bio-Research Risk Assessment Skill**

*Does the skill try to make a project risk-free?*
No. The Risk Assessment and Assumption Analysis skill in Anthropic's Bio-Research plugin holds that risk-free projects tend to be incremental. Its principle is "Don't avoid risk; befriend it," which in practice means naming risk, quantifying it and steadily chipping away at it.

*What does it try to improve?*
Likelihood of success. The skill treats a two-axis evaluation as the most important concept in problem choice, with likelihood of success on the X-axis and impact if successful on the Y-axis. Its systematic risk analysis addresses the X-axis, with the goal of shifting the project to the right.

*How should I score my assumptions?*
Each assumption gets a risk level from 1 (very likely to hold) to 5 (very unlikely), under four critical rules. Be brutally honest by trying to convince yourself that you are wrong. Keep biological assumptions distinct from technical ones. Consider whether the technical ones might improve over time. Note which assumptions depend on earlier ones succeeding.

*What does a healthy risk profile look like?*
Phase 4 of the skill lists four favorable signs that it calls green lights. Early Go/No-Go means the riskiest assumption can be tested in under 6 months. Multiple Candidates means the project can succeed with several different outcomes. Graceful Degradation means that when one assumption fails, another provides an alternative path. Risk Distribution means the high-risk assumptions are balanced across the timeline.